**What's the "Refuse in the result, and keep the surface fixed" part of the commerce-trust-safety skill about?**

It is one group of rules in the commerce-trust-safety skill, which ships with the commerce-builder Claude Code plugin in the anthropics/commerce-agents repository. That skill lists the rules that the reference shopping agent and merchant agent enforce in code, most of them with the module that implements them. This group covers three things. The first is how refusals come back: a blocked call and a failed call are both returned as tool results. The second is how the tool list is set, which is from the config. The third is how the reference MCP servers bind, which is to loopback unless an authenticating gateway is declared.